**Q: I'm new to External Storage in the Claude API. When my bucket fails verification, how does the API describe what went wrong?**

External Storage is a bucket registered from your organization's own cloud account, and the beta describes each verification problem with a `BetaExternalStorageFailedCheck` object. One object stands for one check that the verification failed, and it has three fields:

- `check` is the name of the failed check, such as `versioning`.
- `message` says what failed and how to fix it, in plain words.
- `role` is the part of your access grant that the check is about, such as `ingest`, or `null` when the check isn't about one.

Read `message` for the fix, and let your code branch on `check`.